**`team-platform-and-data`: adding the pair's IdP group for Claude apps gateway**

A group such as `team-platform-and-data` is the first piece of setup when a Claude apps gateway developer needs to bill either of two teams. The administrator creates it in the identity provider (IdP) and adds the developer to it. Membership is not visible to the gateway immediately for someone who is already signed in. That developer has two options: run `/login` again in Claude Code, or wait until the next silent refresh happens.